# Worked example: reviewing a retyped attribute in the Anthropic Terraform provider

Suppose a pull request to anthropics/terraform-provider-anthropic changes a resource attribute from a string to a number. The repository's REVIEW.md permits a changed type, shape or name when the same pull request migrates existing state, so that a resource created under the base branch still plans, applies and destroys under the head. For an attribute that means a schema `Version` bump plus a `StateUpgrader`. A renamed resource type would use `MoveState`, and a data source or the provider block could not qualify, having no state to migrate.

The reviewer examines the migration:

- Is there an upgrader from every earlier `Version`, or only the latest? All are needed.
- Does each stored value keep its meaning, with none dropped or reinterpreted?
- Does a checked-in test run the migration on state as the base writes it?
- Does a test, or a described Terraform run, show an empty plan after the configuration is updated, and a working destroy?
- Is the user's remaining work, such as a configuration edit or a `moved` block, written in words fit for the release notes?

CI's `breaking-changes` job reports the type change however good the migration is, because it gives the head the base's configurations. A missing upgrader would appear as `rejected` at the `live` stage, with an error about reading or upgrading state. The reviewer matches each finding to the declared change by resource type and path and reports anything left over. Proof of the migration comes from the pull request, not the job.

If the same pull request also forces a replacement, that part stays blocking. The exception covers only the migrated type or attribute and its configuration edit, and no migration helps with forced replacement, narrowed validation or a different request at apply.